Selecting which turns escape summarization is the application's job, because the Claude API offers no parameter for it. In a ten-message history, for instance, a developer who wants the final four messages preserved sends the first six in the compaction request and holds on to the rest. The boundary between those two groups is called the cut point, and choosing it is the first step of keep-tail compaction, the beta feature that summarizes older turns and resends recent ones unchanged.